**Our Kubernetes nodes can't run gVisor, and Kata is out too. I assumed that rules out self-hosting Claude Managed Agents entirely. Right?**

No, there is a fallback. When nodes can run neither gVisor nor Kata, self-hosted Claude Managed Agents can run its sandboxes as ordinary containers under `runc`, which is the standard container runtime. Anthropic still recommends a sandboxed runtime, because gVisor and Kata separate agents' commands from the node's kernel and `runc` shares that kernel with them. The `runc` route also has conditions: the cluster must be outside Google Kubernetes Engine (GKE), and the sandbox nodes must carry no other workloads.